"How long before we have to swap this model out?" a city library system asks the contractor who is building its catalog-tagging service. The contractor has no staff to spare for a surprise migration and needs a date for the maintenance plan.

For Claude Haiku 5.5 (`claude-haiku-5-5`), Anthropic states a retirement commitment: the model will be retired no sooner than October 7, 2027. That is one year after its release on October 7, 2026.

The date is a lower bound and not a scheduled shutdown. The contractor can write in the plan that Claude Haiku 5.5 won't be retired before October 7, 2027, but cannot say that it ends on that day. To follow changes, the contractor checks Anthropic's Model deprecations page, which lists lifecycle status and retirement commitments for every Claude model.